**Nightly plugin inventory job: will it fail if our key is unavailable?**

*A scheduled job calls `GET /v1/organizations/plugins` on the Plugins API and writes the results to a spreadsheet. We're on Claude Enterprise with a customer-managed encryption key. What does the job see when that key can't be used?*

It normally gets a successful response with gaps in it. Reads and lists usually keep working while the key is unavailable, but the five fields encrypted with the key come back as `null`: `display_name`, `description`, `manifest_version`, `release_notes`, and `components`. All remaining fields are returned as usual.

Two things to handle in the job: it has to accept `null` in those five columns without crashing, and it has to cope with a `503`, which these requests can also return while the key is unavailable.